**Turning on spend caps in a Claude apps gateway**

Capping developer spend through a Claude apps gateway takes a configuration change, a restart, and an API call. Creating a cap and updating one use the same request, a `POST` whose body names three things: who is covered (`scope`), how much (`amount`), and over what interval (`period`). The request goes to this path on the gateway:

```text
/v1/organizations/spend_limits
```

The gateway serves that path once `gateway.yaml` contains an `admin:` block and the gateway has been restarted.